**Prompt cache hits across users (Python Agent SDK 0.1.57)**

Working directory, memory and git status are per-user, dynamic sections of the system prompt in the Claude Agent SDK for Python. An application serving several users and wanting cross-user prompt cache hits gained a way to move those three sections out of the system prompt in version 0.1.57. The setting that did this was added to `SystemPromptPreset` under the name `exclude_dynamic_sections`.